**Annotated reference: `ICustomizedVideoContainerEvent` in the Zoom Windows Meeting SDK**

In Custom UI mode, a Zoom Windows Meeting SDK app hears about its video container through `ICustomizedVideoContainerEvent`. The Virtual Method Implementation Guide in the partner-built Zoom plugin (anthropics/knowledge-work-plugins) lists six required methods for SDK v6.7.2.26830:

```cpp
class VideoContainerEventListener : public ICustomizedVideoContainerEvent {
public:
    void onRenderUserChanged(IVideoRenderElement* pElement, unsigned int userid) override;
    void onRenderDataTypeChanged(IVideoRenderElement* pElement, VideoRenderDataType dataType) override;
    void onLayoutNotification(RECT wnd_client_rect) override;
    void onVideoRenderElementDestroyed(IVideoRenderElement* pElement) override;
    void onWindowMsgNotification(UINT uMsg, WPARAM wParam, LPARAM lParam) override;
    void onSubscribeUserFail(ZoomSDKVideoSubscribeFailReason fail_reason, IVideoRenderElement* pElement) override;
};
```

*`onRenderUserChanged`.* The user changed for a video render element.

*`onRenderDataTypeChanged`.* An element's data type changed. The `VideoRenderDataType` argument is `VideoRenderData_Video`, `VideoRenderData_Avatar` or `VideoRenderData_ScreenName`, which stand for video, avatar and screen name.

*`onLayoutNotification`.* The container was resized. This is where the app recomputes element positions and lays the video elements out again.

*`onVideoRenderElementDestroyed`.* A video render element was destroyed.

*`onWindowMsgNotification`.* Mouse and keyboard window messages arrive here, forwarded from the SDK's child HWND (its child window handle).

*`onSubscribeUserFail`.* Video subscription failed for an element. The `ZoomSDKVideoSubscribeFailReason` argument has six listed values: `ViewOnly`, `NotInMeeting`, `HasSubscribe1080POr720`, `HasSubscribeTwo720P`, `HasSubscribeExceededLimit` and `TooFrequentCall`. In this method the reason comes first and the element second, unlike the other element callbacks, where `pElement` is the first parameter.